Reviewing an agent on Amazon Bedrock, a cloud architect named Femi sees an AWS role attached to it. He assumes that every session of the agent is locked to that role.

That reading is wrong. In the `anthropic_beta_bedrock_agent` data source of the Anthropic Terraform provider (public beta), which retrieves a Managed Agents agent, `execution_identity` is the IAM role that a session can take when its create-session request names no role. As an object it has this shape:

```json
{"type": "aws_role", "role_arn": "<role ARN>"}
```

Terraform exposes the role's ARN, its AWS identifier, as `execution_identity.aws_role.role_arn`.

Two limits matter for Femi's review. The field does not restrict the roles of the agent's sessions, because a create-session request can name another role. It is also not the execution role of the session's sandbox, so he cannot read the sandbox's role from it.